N26 applies Claude to financial crime analysis, where it works as an assistant to the bank's analysts. Anthropic's customer story about N26 lists three contributions: Claude synthesizes customer data, recommends actions, and automatically drafts investigation reports. The use case is one of several at N26, a fully licensed digital bank serving 24 European markets.